**Design note: the all-scopes test agent in a Keycloak realm**

Keycloak can act as the authorization server for workload authorization grants, which a self-hosted Claude Managed Agents deployment signs for its agents. Keycloak doesn't check a grant's `typ`, `agent_id` or `resource`, so realm settings take the place of those checks. An administrator verifies the realm by breaking one setting at a time and confirming a refusal.

*One user with every role.* The test agent gets a Keycloak user by the usual steps: no group, assigned roles, and an identity provider link to the agent. It differs in holding the role of every scope of the MCP server. Anyone able to start this agent's sessions therefore has every scope, so the user is deleted whenever testing ends.

*Change, call, undo, call.* Each test changes one setting, has the agent call a tool, and restores the setting. The identical call must then succeed. Every call, failing or succeeding, uses a new session and a vault credential that has every scope.

*One role at a time.* The role removal test takes away a single role, calls a tool that needs it, and looks for `did not accept` in the session's deployment log. It runs once for each role. An agent without a role still receives a token, and only the MCP server's audience and scope checks stop that token. Any later change to roles calls for this test again.

*Scheduling.* Role removal is the only test change that can't stop other agents. The changes to the mapper URL, the **Custom audience mapping** value and the enforced claim name can stop any agent, so the rerun after an upgrade happens while no agent works. A failed test means fixing that check and then repeating all of the tests.